Receipts in a bookkeeping tool are sorted into categories by Claude, and until yesterday the prompts appeared in the traces. The server still has `ANTHROPIC_OPEN_TELEMETRY_TRACES_CONTENT_MODE=content` set. The only change was a Python commit that chose where trace records go:

```python
client = Anthropic(open_telemetry={"tracer_provider": provider})
```

That commit explains the symptom. The Anthropic SDK does not blend OpenTelemetry settings from code with settings from the environment. Once the client receives `open_telemetry`, the option's environment variables are overridden entirely, and each nested key left out falls back to its default even when its variable is set. Here the content mode reverted to `metadata_only`, which omits prompts and responses. Stating the mode in code, next to `provider` (the tracer provider object that creates the spans), restores them:

```python
client = Anthropic(
    open_telemetry={"tracer_provider": provider, "traces": {"content_mode": "content"}}
)
```